**Q: We're just getting started with AI at my company, and everyone has a favorite idea. How many pilots should we actually run first?**

A: Anthropic's Enterprise AI Transformation Guide suggests selecting one or two initial projects. They should demonstrate AI's value while also building organizational capability. The guide adds that these pilots should span different business functions in order to showcase AI's versatility. Its own examples show what that spread can look like: an internal chatbot for common IT and support questions, or a coding agent like Claude Code for software development across multiple business units.